**Q: Compiler's denied in the translation loop. When does it run, then?**

In Step 4. The Claude Code Migration Kit keeps the compiler away from agents while they draft translations in Step 3, whose contract is "drafts don't need to compile." In Step 4, a single survey-build script runs the compiler once per round, and the resulting error list arrives as a machine queue. One script doing one build per round avoids the situation the kit warns about, in which an expensive build is run independently by 64 agents. The exception is a target with a cheap typecheck, such as `tsc` or `go vet`, which the kit advises running inside the loop.